**We tested two Claude models at default settings and picked the cheaper one. My colleague says that's not a real evaluation. What's missing?**

Your colleague has a point. The full method has four steps:

1. Take a few tasks from production logs, weighted like real traffic. Give each an outcome check (tests pass, ticket closed, row count correct) and record cost per task beside the score.
2. Baseline the model tiers across effort levels, not just the default, and plot score against spend.
3. Only if that curve shows a gap effort can't close, add the multimodel strategy that fits and re-run the suite. It must beat the single model's whole curve.
4. Run the winner in shadow on a slice of traffic before cutover, and keep the suite running afterward.